# Troubleshooting: no prebuilt worker on Google Cloud

**Applies to:** Claude Managed Agents self-hosted sandboxes on Claude Models on Google Cloud (Anthropic managed).

**Symptom.** A developer tries to start the `ant` CLI's prebuilt worker with an environment key from the Claude Console, and wonders whether self-hosting is offered on this platform at all.

**Is the feature available?** Yes. Self-hosted sandboxes, which run an agent's tool calls on your own infrastructure, are in beta on Claude Models on Google Cloud (Anthropic managed), just as on the Claude API and Claude Platform on AWS. The beta covers every model available in Managed Agents, so the model choice is not the cause.

**Cause.** On this platform you supply the environment worker yourself. The worker is the process that claims queued sessions and runs their tool calls, and yours must call the Environments Work endpoints directly. Console-generated environment keys don't work there either.

**Fix.**

1. Write your own worker against the Environments Work endpoints and give it the environment ID.
2. Authenticate it with Google Cloud credentials, and grant its identity `roles/claude.user` on the project.
3. Assign it an ID that no other worker uses, and send that ID in the `Anthropic-Worker-ID` header on every poll for work.
4. Use the beta header that the feature requires, `managed-agents-2026-04-01`.

**If the session just sits there.** A session with no connected worker stays queued and does not fail. The check that a worker is connected counts only workers that send `Anthropic-Worker-ID`.